Adopting Message Threads in the Claude API has consequences beyond code structure. The feature has an effect on price and an effect on rate limits, so cost estimates and capacity plans should account for it. The `cache_control` setting can be applied to a thread. For implementation, SDK helpers for Message Threads are provided per language, and a developer uses the helper that matches the SDK language of the project.